**Q: How can I tell whether a sandbox's policy has wandered from the file in my repo? And would that show me what the agent got up to?**

In the claude-quickstarts OpenShell demo, use `openshell-prover`, which is installed with NVIDIA OpenShell. It checks that one policy allows nothing that a second policy, called the boundary, does not. The demo fills the `SESSION_ID` and `ENVIRONMENT_ID` placeholders into a copy of `policy.yaml` to make the boundary, exports the sandbox's policy, and compares them. Here `$session` and `$environment` hold those IDs and `$sandbox` the sandbox's name:

```sh
sed -e "s/SESSION_ID/$session/" -e "s/ENVIRONMENT_ID/$environment/" policy.yaml > boundary.yaml
openshell sandbox get "$sandbox" --policy-only > sandbox.yaml
openshell-prover check sandbox.yaml --boundary boundary.yaml
```

That detects drift, and only drift. The prover compares two policies and says nothing about what an agent did.